**Exercise: predict the spans before running a Claude Managed Agents chat request**

*Setup.* A web app has OpenTelemetry tracing on in both the Anthropic SDK and the Claude API. Its `POST /chat` handler starts the SDK's session tool runner and forwards a user's message to a Managed Agents session. During the run, the agent uses `bash`, work happens on another thread, and the model asks for the custom tool `list_issues`. A span is one step in the trace, and a turn is one stretch of agent work.

**1. How many session event requests sit under the root?** Four. The root is the app's `POST /chat` SERVER span. The runner lists and streams events (`anthropic.sessions.events.list`, `anthropic.sessions.events.stream`), and `anthropic.sessions.events.send` appears twice. The SDK's `anthropic.custom_tool_use list_issues` span is also under the root.

**2. Why two sends for one user message?** The app calls `sessions.events.send` with the message. The runner, after running the custom tool, uses that same call to deliver the result.

**3. What lies between a send call and its turn?** The SDK's `CLIENT` span is the parent of the API's `SERVER` span with the same name, and `anthropic.session.turn` is the child of that server span. The turn can keep going after the server span has closed.

**4. How many turns, and how does the first end?** Three. The first stops with `requires_action`, the stop reason for a turn in which the model asked for a custom tool. A turn on another thread is nested inside it. The last is a separate span that begins with the tool result, under the second send request.

Managed Agents tracing works with all models on the Claude API, Claude Platform on AWS and Claude Models on Google Cloud (Anthropic managed).